`thinking.block_binding.prefix_mismatch_behavior` set to `"drop_block"` tells the Claude API to drop thinking blocks that fail the prefix check on Claude Fable 5.2 or Claude Mythos 5.2, so the request continues without the 400 error. The prefix check fails when `system`, `tools`, or an earlier message changed ahead of a block. The setting is in beta and needs the `thinking-binding-controls-2026-08-01` beta header. This fragment shows only the relevant field:

```json
{
  "thinking": {
    "block_binding": {
      "prefix_mismatch_behavior": "drop_block"
    }
  }
}
```

Use it as a stopgap and fix the edit, since dropping blocks can raise output tokens.